MCP tunnels on Claude Platform are a research preview feature. They are not switched on by default: a developer has to request access through the form at https://claude.com/form/mcp-tunnels before trying them. A tunnel lets Claude reach MCP servers through a tunnel domain, and the tunnel stack can be installed on Kubernetes with the Anthropic Helm chart. Claude Enterprise customers have separate guidance for MCP tunnels in Claude Enterprise.